Mid-Ohio Food Collective's goal, as its Chief Innovation Officer Nick Davis put it in Anthropic's case study, is "Right food, right time, right place, right service." The case study says a pantry visit is usually a symptom of something else, such as a lost shift, a medical bill or a rent increase. The Food Collective therefore works to connect households to housing, health and benefits support, and to reduce how long they need charitable food assistance.